Detailed logs help when testing a Claude Code hook, and starting Claude Code in debug mode provides them:

```bash
claude --debug
```

Confirming that a hook's output is valid JSON is a separate check, done with `jq`. Both recommendations, debug mode for testing and `jq` for validation, come from the hook-development skill in the plugin-dev toolkit that Anthropic publishes in its claude-plugins-official repository.